A new background session on one's own computer can be created from the Claude app by forking an existing Claude Code session. The session being forked is one that was started with `claude --remote-control` or with the `/remote-control` command. Anthropic's changelog for Claude Code, its agentic coding tool, lists this ability to fork from the app as an addition in version 2.1.273.